**Where does the Claude Console show the actual reason an OpenTelemetry export broke? All I can see is a one-word status.**

The detail is behind a hover. Each destination, meaning an OTLP endpoint that the Claude API sends spans to, has a state in the **Delivery** column.

If it reads **Failing**, the most recent delivery failed, and pointing at the word reveals the last error, such as "Timeout" or "HTTP error (status 404)". If it reads **Disabled**, the destination isn't receiving spans, and pointing at it tells you why. The API itself disables a destination after a `3xx` redirect or after all deliveries fail for 24 hours.

The state can lag by up to a minute, and right after you enable a destination again it can still show **Failing** with the old error until the next delivery.